# Three ways to run hooks on Windows devices without Git: a comparison

Administrators of Claude Desktop on 3P whose Windows devices lack Git for Windows make one of three changes to their hooks, whether those come from a plugin or from Claude Code managed settings.

| Approach | What changes |
| - | - |
| Keep a Bash hook | The device gets Git for Windows |
| Run without a shell | The hook moves to exec form, with `command` and `args` |
| Keep a PowerShell hook | The hook sets `"shell": "powershell"` and `"onFailure": "block"` |

**Bash.** Git for Windows goes in its default location (`C:\Program Files\Git`) on each device. Any `"shell": "powershell"` comes off the hook, and Claude Desktop is quit and reopened.

**Exec form.** `command` is an executable's path without extra quotes, as in `"command": "C:\\Program Files\\Guard\\guard.exe"`. Arguments belong in `args`, which is `"args": []` when there are none, and the project folder is written `${CLAUDE_PROJECT_DIR}` with its braces. This rules out `.cmd`, `.bat`, and Bash scripts.

For both of these, a failed or timed-out hook lets the tool call go ahead unless the hook has `"onFailure": "block"`.

**PowerShell.** The call operator `&` starts the program, as in `"command": "& \"C:\\path\\guard.exe\""`. Nothing runs after the program, and its stderr isn't redirected. In a `PreToolUse` hook, exit code 0 lets the tool call go on and 2 blocks it, which a `.ps1` script signals with its own `exit 0` or `exit 2`.

PowerShell has two traps. A script that runs a program on its last line ends with 0 even if the program returned 2, so the command itself should start the program. A command ending in `exit $LASTEXITCODE` exits with 0 when the program can't start, and the tool call then proceeds despite `"onFailure": "block"`.